# Citation rules in Clinical Trial Forecast

The Clinical Trial Forecast skill, published in Anthropic's anthropics/life-sciences repository, returns a probability of success for a clinical trial together with a cited report. Its `reference/sources.md` requires that every fact be cited inline, in square brackets, using one of four forms:

```
[NCT01234567]
[PMID 12345678]
[DOI 10.xxxx/yyyy]
[URL https://...]
```

The first form is an NCT id, the identifier of a trial's registry record, and it is the form that registry facts use. The second is a PubMed id, the third a DOI, and the fourth a web address.

Documents attached to a run live under `sources/docs/`. When such a document has no identifier of its own, it is cited by its path, in the URL form:

```
[URL sources/docs/<name>]
```

One sentence sets the boundary for all of this: "A fact with no source you can cite does not go in."

A similar discipline applies to trial records that Claude builds from web search results, which happens only in a run with no registry connector and no web fetch. There Claude fills just the fields that a search result states. It prefers the registry's own page text when a result displays it, and turns next to the sponsor's releases and publications. Each value is copied exactly as the result gives it, and the remaining fields are left `null` or `[]`. In both the report and the records, then, unsupported content is omitted and not supplied from memory.